One attempt in an eval of a Claude application times out with nothing to grade, another returns a full answer, and a third returns text that stops at `max_tokens`. The second and third both produced scorable output, so each is stored as a `results.jsonl` row with its `stop_reason`, and the third is additionally marked `status: truncated`. The first has no output to score, so the runner tags it with a failure class and sends it to the sidecar file `errors.jsonl`.